**I read somewhere that memory stores behave identically on every self-hosted Claude Managed Agents worker. True?**

Only partly. Both kinds of stock worker support memory stores, but they differ in how much say you have over syncing. The `ant` CLI worker runs memory stores with the default sync settings. The SDK workers, offered in Python, TypeScript, and Go, make sync configurable.

So the choice depends on whether the defaults suit you. If they do, memory stores are no reason to leave the CLI worker. If you need to adjust how sync works, deploy one of the SDK workers. This applies to self-hosted workers, a beta feature of Managed Agents on the Claude API and Claude Platform on AWS.